A team lead named Arjun added his gateway's model to Claude Code's `/model` picker with `ANTHROPIC_CUSTOM_MODEL_OPTION`. New hires now see a cryptic ID in the menu and keep asking in chat what it is for.

Two Claude Code variables label that custom entry. `ANTHROPIC_CUSTOM_MODEL_OPTION_NAME` sets its display name. When it is unset, the entry shows the model's name if Claude Code recognizes the ID, and the model ID otherwise, which explains what Arjun's team sees. `ANTHROPIC_CUSTOM_MODEL_OPTION_DESCRIPTION` sets the description, whose default is `Custom model (<model-id>)`.

```json
{
  "env": {
    "ANTHROPIC_CUSTOM_MODEL_OPTION": "gw-prod-7731",
    "ANTHROPIC_CUSTOM_MODEL_OPTION_NAME": "Team gateway model",
    "ANTHROPIC_CUSTOM_MODEL_OPTION_DESCRIPTION": "Use for backend repositories"
  }
}
```

Without the last line, the row's description would read `Custom model (gw-prod-7731)`.